# Review comments on an admin policy for Claude Code 2.1.328

An administrator drafted notes for managed settings, the settings that an organization's admin applies to Claude Code. A reviewer checked each line against version 2.1.328 (November 19, 2026).

> "Our managed `PostToolUse` hook logs every call, including refused ones."

This is out of date. The release stopped managed `PostToolUse` hooks from firing for calls refused before they ran, so no log entry, rewrite, block or stop happens there. `PostToolBatch` is only a partial substitute: it gets most of those calls and does not mark them as refused.

> "The managed UserPromptSubmit hook redacts what Code Mode scripts print."

It no longer does. Code Mode, where Claude runs scripts that call tools, stopped running UserPromptSubmit hooks on script output, managed ones included. Move the redaction to a PostToolUse hook with `updatedToolOutput`.

> "A `claude.ai <name>` entry in `deniedMcpServers` has no effect in cloud sessions."

Please correct this. Entries of that form were changed to apply to the connector in cloud sessions and self-hosted runner sessions too.

> "An app that embeds Claude Code could override us through the policy plugin."

Embedding apps did gain support for switching on the plugin's `allowManagedModsOnly` option, but an admin's managed settings still win.

> "We guard Claude's GitHub tools by name, and runners keep the built-in `gh api`."

Where settings guard those tools by name, the self-hosted runner's built-in `gh api` became off by default. Add `--use-anthropic-gh true` if it should stay available.